A publishing house on the Claude Enterprise plan has two workflows to roll out. One applies the house style guide, which nearly every employee needs. The other builds royalty statements, a job done by three people in finance. Ingrid, the organization owner, wonders whether both should be switched on for all staff from day one.

Both are skills, and her question concerns their default status. On Team and Enterprise plans, owner-provisioned skills are enabled by default for everyone, and users can toggle individual ones off, though they can't delete them.

The recommended practice is to weigh the default for each skill. A skill that is broadly useful to most users, like the style guide, should be enabled by default. A specialized skill, like the royalty one, should stay disabled by default for the users who don't need it.